The Common Room signals guide, a reference file in the Common Room plugin's account-research skill, closes its interpretation principles with "Contextualize against account stage." It names three stages. For an account in a trial, conversion signals dominate. For a mature customer, the relevant signals are those of expansion and churn risk. For a prospect, intent signals are paramount.